A museum's audio-guide team is moving its backend from one hostname to another next week and plans to leave a forwarding rule on the old address so that agent notifications keep flowing.

That rule would stop them instead. Claude Managed Agents webhooks (beta on the Claude API and Claude Platform on AWS, header `managed-agents-2026-04-01`) never follow redirects. The first `3xx` response sets the endpoint to `disabled` immediately, with the `disabled_reason` `auto-disabled: endpoint URL returned a redirect (3xx)`, and that delivery isn't retried.

To move an endpoint:

1. Add a new endpoint in the Claude Console with the new URL and the same event types.
2. Delete the old endpoint.
3. Update `ANTHROPIC_WEBHOOK_SIGNING_KEY`, because the new endpoint has its own `whsec_` signing secret.